"I merged the correction this morning, so which call makes claude.ai pick it up?" asks a developer at a museum. The exhibit-label plugin lives in a repository that feeds the museum's plugin catalog, and she wants her merge job to trigger the refresh.

The Plugins API on Claude Platform has no such call. For a plugin in a marketplace synchronized from Git, the way to store a new version is to change the files in the repository, and the next synchronization stores that version. Her merge has already done the first part.

If the curators need the fix sooner, someone who manages the marketplace can start a synchronization in claude.ai. The Plugins API cannot start one, so the merge job ends once the repository has changed, and an early refresh is a task for a marketplace manager.